A technical writer browsing the sample folder of an infrastructure tool notices two subfolders that appear in neither table of runnable samples, and she wonders what they are for. In the `examples` directory of the Anthropic Terraform provider's repository, anthropics/terraform-provider-anthropic, those folders are `resources/` and `provider/`. The files inside them are the snippets shown on the reference pages in `docs`.

They serve a different purpose from the listed examples. The entries under `examples/organization/` and `examples/managed-agents/`, such as `federated-ci` or `coding-agent`, are complete configurations to copy and run. The files in `resources/` and `provider/` are the code that a reader sees on a reference page. If she wants to find the file behind a snippet on one of those pages in `docs`, she looks in these two folders; if she wants something to run end to end, she picks a listed example.